Anthropic's "Cloud platform pricing" and a pair of AWS references together document pricing for Claude on Amazon Bedrock. The Anthropic material sits in the Claude Platform documentation and supplies Anthropic's pricing details. On the AWS side, one reference is the Amazon Bedrock pricing page at https://aws.amazon.com/bedrock/pricing/, and the other is the Bedrock pricing guide at https://docs.aws.amazon.com/bedrock/latest/userguide/bedrock-pricing.html. These three are the pricing resources for developers who reach Claude through Bedrock's `bedrock-runtime` endpoint, which offers the `InvokeModel` and `Converse` APIs.